A wedding photographer has three out-of-town jobs coming up and needs a room near each venue. She has heard that some hotel rooms are sold at wholesale rates that differ from the prices shown to the public, and she wants to know whether she can look at both kinds while working in Claude.

The Claude marketplace on claude.com lists a plugin for this purpose, called Brek - Hotel Wholesale Booking. Its listing sums it up in one line: "Search and compare hotels with public and private wholesale rates." It fits her question because it covers both kinds of rate. To use it, she opens the listing at claude.com/marketplace/plugins/brek-hotel-wholesale-booking and selects "Add to Claude", which opens in a new tab. The listing adds one condition: exact private prices, along with sign-in, payment and booking, are completed on brek.com.